**Plugin usage per member, per group or per surface**

To see plugin usage split per member, per RBAC group or per product surface, a caller asks the Claude API's Get Plugin Usage endpoint for the dimension `user_id`, `rbac_group_id` or `product`. Any other dimension is rejected with a 400. The chosen dimension values come back as extra fields on each row, and further pages are reached with `next_page`, just as without grouping. The dimensions go in `group_by[]`, which accepts up to 100 entries.

```
GET /v1/organizations/analytics/plugins?date=2026-03-02&group_by[]=product&group_by[]=user_id
```